Lucía is designing an admin screen and has drawn a single "remove" button next to each stored credential. Before building it, she checks whether the Claude API treats removal as one action. In the beta Vaults API, where credentials live inside a container called a vault, deleting and archiving a credential are separate operations.

```
DELETE /v1/vaults/{vault_id}/credentials/{credential_id}
POST   /v1/vaults/{vault_id}/credentials/{credential_id}/archive
```

The first request deletes the credential, using the DELETE method on the credential's own path. The second archives it, using POST with `/archive` added at the end. Each needs the `vault_id` and the `credential_id`. Lucía must therefore decide which endpoint her button calls, or give the screen two buttons, one for deleting and one for archiving.